Once a second repository needs the same Claude Code setup as the first, the pieces can be packed together. Skills, subagents, hooks, and MCP servers all fit in a single unit that installs as a whole, and that unit can also be distributed to others via a marketplace. Claude Code's name for this bundle is a plugin, which acts as the packaging layer for its other extensions.